An on-call developer gets a report that a form froze for one user. She wants the cause, and she wants to spend her time judging an explanation instead of watching footage.

Subtext, session replay built for AI agents, describes this workflow in its Claude marketplace listing. Given a Subtext link, the agent jumps to the right moment in the session. It inspects screenshots and accessibility trees, diffs DOM state (compares the page's element structure between moments), and reads console and network activity to find the root cause.

The listing says the agent then does one of two things: it files the fix, or it hands the finding to the person. Her role comes at the end. In the listing's words, "You review the answer, not the replay."